**Confident wrong answers to multi-step questions**

A developer who asks a language model a question with several steps, and has it answer at once, may get back a response that is confident and incorrect. Avoiding that outcome means letting the model work the problem out before it responds. On Claude Platform, the feature built for this is extended thinking, in which Claude generates reasoning tokens (a chain of thought) ahead of the answer. With Claude Opus 5, it runs as adaptive thinking.